Clicking through Claude Console menus, a contractor working on a sleep clinic's intake summarizer can't find any option for health data. The product will process patient information, and she was asked to get that approved before development continues.

What she needs is HIPAA-ready Claude API access, and it takes an admin. In an eligible organization, an organization admin opens the Data privacy page in the Claude Console (`platform.claude.com/data-controls/privacy`), reviews Anthropic's standard BAA (business associate agreement), and executes it there. Anyone who can't open the page or find the option should ask an organization admin to enable HIPAA readiness, which is the contractor's next step.

If the clinic requires a negotiated BAA instead of the standard one, the route is the Anthropic sales team. Because HIPAA readiness is enforced for the whole organization, workloads that don't require it belong in a separate organization.